**Q: We're on a HIPAA-ready Claude Enterprise plan, and the HIPAA configuration is now applied to both Claude Code (local mode) and Cowork (local mode). Some of us work in the terminal and others in Claude Desktop. Who exactly is covered?**

Both groups are. With the configuration applied to both products, three surfaces are Eligible Services under Anthropic's signed Business Associate Agreement (BAA): Claude Code in the terminal, Claude Code in the Code tab of Claude Desktop, and Cowork in Claude Desktop. Anthropic keeps requests from both products under standard retention, so members can also use Covered Models such as Claude Fable 5, which require 30-day retention. The BAA doesn't cover Cowork in the cloud, which isn't available with the configuration applied.